# Lab exercise: observe thinking events in a Claude API stream with Python

**Goal.** See how two kinds of thinking block travel through a stream: `thinking` blocks, and `redacted_thinking` blocks, which hold encrypted data in place of reasoning redacted for safety.

**Setup.** This Python function takes each event's `data` payload, parsed into a dictionary, and prints a label.

```python
def label(event):
    if event["type"] == "content_block_start":
        print("open", event["content_block"]["type"])
    elif event["type"] == "content_block_delta":
        delta = event["delta"]
        if delta["type"] == "thinking_delta":
            print("thinking chars:", len(delta["thinking"]))
        elif delta["type"] == "signature_delta":
            print("signature received")
    elif event["type"] == "content_block_stop":
        print("close", event["index"])
```

**Observation 1: order.** A `thinking` block opens with an empty string, emits `thinking_delta` events, emits a single `signature_delta`, and closes.

**Observation 2: sizes.** Character counts can jump between small and large because content is processed in batches. A count of 0 may sit in a block that has text in other events, so one empty delta doesn't make the block empty.

**Observation 3: redaction.** If a `redacted_thinking` block appears, it is already complete in `content_block_start`. An estimated token count (a beta feature) may follow it.

**Discussion.** The function deliberately prints nothing about the signature's contents or size. The value is opaque, so parsing it or depending on its length is unsupported. It encrypts the full thinking and stays the same whichever `display` value the request used. The API needs it to verify that Claude wrote the block and to restore the reasoning in later requests.

**Follow-up.** Use this function for inspection only. For the message that you store and send back, call the SDK's final-message helper, which keeps each block together with its signature.